**Which beta header do I send for Claude fallback credit?**

*There seem to be four betas. Do the original call and the retry need the identical one?*

They don't. Fallback credit is the Claude API beta in which a refusal returns a token that a retry on another model redeems. Send one of these betas on the request that might be refused, and one on the retry:

* `fallback-credit-2026-07-01`
* `fallback-credit-2026-06-01`
* `server-side-fallback-2026-07-01`
* `server-side-fallback-2026-06-01`

Any of the four gets you the token fields on a refusal. They differ in what else you get: the object form of the token and the outcome object, `usage.fallback_credit`, are supported only by `fallback-credit-2026-07-01`. If you want the outcome of the redemption reported in the response, that is the beta to pick.